**Q: We're moving some traffic to Claude Haiku 4.5. Our agent depends on REPL state sticking around in the code sandbox. Will that carry over if we keep `code_execution_20260120`?**

No, it won't. Claude Haiku 4.5 (`claude-haiku-4-5-20251001`) accepts both the `code_execution_20260120` and `code_execution_20260521` tool types on the Claude API, so the tool type itself is valid there. However, programmatic tool calling (sandbox code calling your request's other tools) isn't available on Claude Haiku 4.5, and REPL state persistence depends on it, so that is unavailable too. On this model, both newer versions behave like `code_execution_20250825`, which supports Bash commands and file operations. Send to Claude Haiku 4.5 only the work that those capabilities can handle.